A bench biochemist is about to receive a few designed miniproteins. He wonders whether they fold without their target, whether they stick to copies of themselves, and what he could use as a non-binding comparison in his assays.

Those answers sit in topic 4, robustness, of the dossier that the binder-gauntlet skill (anthropics/life-sciences repository) has Claude write. It covers four items. Pose persistence reports how well interface contacts and the pose hold across seeds and predictors. Self-association comes from co-folding two copies of a binder, where a confident homodimer is a flag. Refold-alone means folding the binder with no target and comparing it with the designed monomer. Binding-dead mutants are given for the lead designs only: 2–3-residue hotspot knockouts or charge reversals at the designed interface, re-predicted and named for the lab.